**Q: New here. Nobody on my team has a preference about where to begin speeding up our Claude API chatbot. What's the default starting point?**

Begin with caching, streaming and thinking display. These three are the request and display settings, and they come first when nothing else, such as an explicit request or a profile of your workload, has set an order. Their aim is to reduce the wait, or at least the portion of it a person sees, without changing what the model can do. That aim doesn't excuse them from testing: run your eval (your quality check on real tasks) on each one. After that come loop and output changes, and the tradeoffs such as fast mode or lower effort go last.